**Rebuilding the tool list on every request**

Some agents assemble their tool list afresh for each request and include only what seems useful at that moment. On the Claude Messages API, this habit breaks a conversation in which a tool was ever answered with `status: "running"`: once that tool's definition is missing, the request fails with a 400 error. Completion of the work changes nothing, because an ended call still needs its tool defined. The requirement belongs to async tools, the feature that lets a slow tool's result arrive later, so add such tools to the list that you always send.